**Maintenance windows in the PagerDuty REST API**

A PagerDuty maintenance window suppresses incident creation for a service over a window of time. It is created through `POST /maintenance_windows` with a body naming the times, a description and the services, shown here in the shorthand of the pagerduty-api skill from Anthropic's claude-tag-plugins repository:

```
{"maintenance_window":{"type":"maintenance_window","start_time","end_time","description","services":[{"id","type":"service_reference"}]}}
```

A single window is read, updated or deleted with `GET/PUT/DELETE /maintenance_windows/{id}`.